**How do I hook Claude in Chrome up to Claude Desktop? I thought I'd done it, but new chats don't use it.**

In the Claude Desktop app, connect it like this:

1. Click your initials in the lower left corner and select "Settings."
2. Find Claude in Chrome in the list and click "Configure."
3. Toggle the connector on, then download and install the extension if you don't have it yet.

These steps add Claude in Chrome to the "Connectors" drop-down in your chats. They don't switch it on everywhere, which likely explains what you're seeing. The connector is disabled by default, so you have to enable it manually from that drop-down for each conversation.